**Q: I thought `access_via` was always filled in on scan project membership events. Some of ours don't have it. Should I treat those as malformed?**

No, the field is optional. On the `claude_code_security_scan_project_member_updated` activity in the Compliance API feed (`GET /v1/compliance/activities`), which logs changes to a person's access to a Claude Code Security scan project, `access_via` describes how the actor was authorized to make the change. Two situations leave it out. It is absent when no project relationship was involved, for example in an automated change. Events recorded before the field was introduced omit it too. Your validation should accept these activities without `access_via`, and the field's type also allows null.